The **Connect workload** wizard in the Claude Console creates the three resources that an Idira Secure Workload Access (SWA) workload needs on Claude Platform: a federation issuer, a federation rule and a service account. Open the Workload identity page at `platform.claude.com/keys/workload-identity`, click **Connect workload**, select **New provider**, then **Custom OIDC**. The wizard finishes by showing a test snippet with IDs to copy. The same values can be sent to the Admin API.